Two developers of a meal-planning app disagree about whether organization-level AWS rules could block Anthropic from their bucket. One says nobody at the company ever wrote such a rule. The answer depends on how the account was created.

They're setting up customer-owned storage, a feature of Enterprise Frontier Safeguards (EFS, in beta) on Claude Platform. An account created with **Sign up for AWS (new)** belongs to an AWS organization whose policies AWS manages, including a resource control policy (RCP) named `ManagedAccountResourceControlPolicy` with the statement `DenyAnyoneOutsideMyOrgAndAWS`. Such an account needs an exception for Anthropic's AWS account, `804820989669`. Before trying to change the policy, they should read AWS's "Managed policies for your organization" page.

For any other account, they ask the team that manages the organization's policies whether an RCP denies AWS STS actions to outside principals. If none does, no change is needed.